**Do I need to write my own paging loop to print every Claude Tag Bundle ID in Python?**

No. A Bundle is a named set of access for Claude in Slack, and the Anthropic Python SDK fetches more pages of them as needed while you iterate over the list result:

```python
client = anthropic.Anthropic()

bundles = client.beta.organization.claude_tag.bundles.list()

for bundle in bundles:
    print(f"{bundle.id}: {bundle.display_name}")
```

Listing your organization's Bundles is how you find a Bundle's ID, which begins with `capp_`. The Enterprise Admin API key in `ANTHROPIC_API_KEY` needs the `read:claude_tag` scope for this call. The Claude Tag API is in beta and restricted to Claude Enterprise organizations.